Checking forty links in a university course handbook takes a link-audit agent longer than its developer expected. The logs show each shell command starting only after the previous one has finished.

That is the default for the `ant` CLI worker in self-hosted Claude Managed Agents (beta, header `managed-agents-2026-04-01`). The `--max-concurrent-calls` flag sets how many tool calls of one session may run at the same time:

- `1`, the default, runs calls one at a time.
- A higher value runs calls concurrently, under the same rules as in the SDK.
- `-1` turns the limit off.

When the poller runs sessions in process, set the flag there:

```bash
ant beta:worker poll --max-concurrent-calls 4
```

If the poller hands each work item to an `--on-work` script, it ignores the flag. In that setup, add it to the command the script starts:

```bash
ant beta:worker run --max-concurrent-calls 4
```